**Q: Which name identifies a review bot for Claude Code on Bitbucket and Azure DevOps? We use both Bitbucket flavors.**

When Claude skips a bot's comments during a watch (its ongoing work on a pull request), type `/steward +` and the bot's name. Each host uses a different name:

* **bitbucket.org**: the bot's display name, with spaces and punctuation removed. In a public repository, the bot also has to be a default reviewer.
* **Bitbucket Data Center**: the name at the end of its profile's web address.
* **Azure DevOps**: its sign-in email address or its account ID.

Adding a bot isn't supported in a session with a limited watch, such as one that uses a Claude API key or Amazon Bedrock.